`0000` is the placeholder number that an author uses when drafting a new SEP, a Model Context Protocol (MCP) proposal, under SEP-1850 (accepted 2025-11-28). The first step of the author workflow is to write the draft in the specification repository at this path:

```
seps/0000-{slug}.md
```

The second step is to open a pull request that contains the draft SEP along with any supporting materials.